**Q: My module builds a list of Workspace IDs and hands it to `anthropic_beta_workspaces` in the Anthropic Terraform provider. If that list turns out empty, I assume the filter is ignored and I get every Workspace back?**

No. An empty `ids` list matches nothing, so you would get no Workspaces at all. The `ids` argument is a list of strings that limits the results to Workspaces with those IDs, and it accepts at most 100 of them.

Naming an ID doesn't guarantee that the Workspace appears, either. The `include_archived` and `include_default` arguments, which govern archived Workspaces and the organization's default Workspace, still apply on top of the ID filter. IDs of Workspaces that the caller can't list are left out of the results.